# Decision guide: allow entry, block entry, or credential in Claude Tag

A Claude Tag Bundle controls Claude's network access through domain entries, which allow or block named hosts, and through credentials. These questions pick among them when you use the Claude Tag API, a beta for Claude Enterprise organizations.

**Does the service need a key or password?** Add a credential. Requests that a credential matches need no domain entry, so you don't pair the credential with an allow entry for those requests.

**Is it a service without credentials, such as a status API?** Add an allow entry. First find out whether the channel's environment, the sandbox Claude works in, already allows the host. If it does, the new entry can reduce access, for example by breaking client certificates or refusing `POST` requests. List any method or port that must keep working in the entry's match fields.

**Should Claude's requests to a host stop?** Add a block entry. Its default covers every port, method, and path on the host. Blocking only part of a host is less dependable and can break some tools. A block entry also leaves some routes open, such as opening a page with Claude's fetch tool, so check which requests domain entries don't cover before relying on one.

**Could the choices collide?** When several entries or credentials match one request, a channel's Bundles come ahead of its workspace's Bundles. Within one level, a block entry wins. A block placed in a workspace Bundle can therefore be overridden by an allow in a channel Bundle, and a host stays blocked everywhere only if you check every Bundle.

**Do you only need to see the current rules?** Read the Bundle's domain entries to audit which hosts it allows or blocks.